The `seo-ai-visibility` skill's catalog refresh, part of Anthropic's Small Business plugin, scores four fields on every product in an online store: the title, the description, the image alt text, and the SEO title and description. Each field is marked pass or fail, and each result comes with a reason. A fifth check looks for duplicate descriptions and flags the clusters of products that share text, since, as the skill's reference puts it, "Stores routinely have the same paragraph on forty products."